The metric a product manager spots first is not necessarily the funnel step that really changed, and a prompt built around it can anchor the analysis there. To have Claude Cowork examine the whole funnel and identify the step that moved, leave the search open at the start of the request. The wording that does this is "find the anomaly," placed at the beginning of the metrics prompt.